**Briefing: what the Zoom plugin's manual RTMS example requests, observes and cleans up**

The RTMS skill of the Zoom plugin for Claude contains a manual WebSocket example for RTMS, the Zoom protocol that pairs a signaling (control) socket with a media (data) socket. Anyone adapting it should know these three behaviors.

**Requested formats.** The media handshake sets `payload_encryption: false`. Under `media_params`, audio uses `content_type: 2` for RAW_AUDIO, `sample_rate: 1` for 16kHz, `channel: 1` for mono, `codec: 1` for L16 (PCM), `data_opt: 1` for a mixed stream and `send_rate: 20` for 20ms chunks. The transcript uses `content_type: 5` for TEXT and `src_language: 9` for English, while `enable_lid: false` keeps the language fixed with no auto-switch.

**Observed events.** Status news comes over signaling. Messages with `msg_type` 8 (STREAM_STATE_UPDATE) and 9 (SESSION_STATE_UPDATE) are logged with their `state`. Messages with `msg_type` 6 (EVENT_UPDATE) are dispatched by event type: participants joining (3, PARTICIPANT_JOIN) and leaving (4, PARTICIPANT_LEAVE), the speaker changing (2, ACTIVE_SPEAKER_CHANGE), sharing beginning (5, SHARING_START) and ending (6, SHARING_STOP), and participant video turning on (8, PARTICIPANT_VIDEO_ON) or off (9, PARTICIPANT_VIDEO_OFF).

**Cleanup.** When an RTMS stopped webhook event arrives, the example looks up both sockets by `rtms_stream_id`, closes them and removes the stream from its maps:

```javascript
if (signalingWs) signalingWs.close();
if (mediaWs) mediaWs.close();

signalingConnections.delete(streamId);
mediaConnections.delete(streamId);
activeSessions.delete(streamId);
```

Reconnection is absent. The signaling `close` handler logs the code and reason, deletes the socket from its map and carries only the comment "Implement reconnection logic if needed".